The Monitoring & Quality Bot is Scenario 4 in the Zoom plugin's Meeting SDK Linux guide, with the goal of monitoring meeting quality metrics and alerting on issues. It obtains service quality information from `meeting_service->GetMeetingInfo()` and checks it on a GLib timeout that fires every 10 seconds. The callback, `check_quality`, returns `TRUE` so that polling continues.

```cpp
auto* meeting_info = meeting_service->GetMeetingInfo();

gboolean check_quality(gpointer data) {
    // ...
    return TRUE;  // Continue polling
}

g_timeout_add_seconds(10, check_quality, nullptr);
```